A stretch of the Activity Feed with no per-request Inference hooks activities may correspond to a period when the circuit breaker was tripped, since none are logged in that state. The breaker, part of this Claude Enterprise feature, suspends enforcement once the AI security server's webhook failures become sustained. Just one entry per trip documents the window, and the feed has nothing else about it. Look for the activity named `inference_hooks_circuit_breaker_tripped`.